**I'm in-house counsel and tried /matter-workspace in the litigation-legal plugin. My profile shows `Enabled` as `✗`. Is something broken?**

Nothing is broken. When `Enabled` is `✗` under `## Matter workspaces` in the practice-level CLAUDE.md, the `matter-workspace` skill in anthropics/claude-for-legal tells Claude not to raise an error, because that state is the expected one for an in-house practice with a single client. Claude is instructed to explain that workspaces are off and that the plugin works from practice-level context automatically. If you do work across multiple clients, it suggests this command, followed by choosing a private-practice setting:

```
/litigation-legal:cold-start-interview --redo
```

Otherwise, you don't need `/matter-workspace` at all.